Sam's team kept a script in the repo's `.claude/settings.json` that checked for approval before each release. After IT rolled out a new policy, it silently stopped firing. The policy set `allowManagedHooksOnly` in Claude Code managed settings. Under it, only hooks defined in managed settings run, plus Agent SDK hooks and hooks from plugins the managed settings force-enable. Hooks in user, project and local settings are skipped, team hooks in Git included.

To keep the gate enforced, the administrator defines it in the managed `hooks` block:

```json
{
  "allowManagedHooksOnly": true,
  "hooks": {
    "PreToolUse": [
      {
        "matcher": "^mcp__.*__release$",
        "hooks": [
          { "type": "command",
            "command": "/opt/example-corp/claude-hooks/release-gate.sh",
            "args": [],
            "onFailure": "block" }
        ]
      }
    ]
  }
}
```

The matcher catches the `release` tool on every MCP server. `onFailure` requires Claude Code 2.1.295 or later.